The Linear MCP server can be integrated with Claude Code so that a developer works with the context of their active projects. MCP servers expose the tools and resources of a third-party service to Claude Code. Tom Moor, Head of Engineering at Linear, described the result this way: "Linear's MCP integration brings Linear projects and issues directly into Claude Code." Anthropic presented the integration in its June 18, 2025 announcement of remote MCP support.